**Q: I'm new to insurance. What actually changed in an AIG underwriter's day once Claude was brought in?**

The starting point of each review changed. According to Anthropic's case study on AIG, underwriters used to spend weeks gathering data before they could start a risk summary. With Underwriting by AIG Assist, the tool AIG created with Anthropic beginning with the Claude 2.0 model, underwriters can now begin each review with two things already generated by Claude: a curated risk summary and a full audit trail. The review opens with that material in place of the weeks of data gathering that used to come first.